**Design note: observing and adjusting a long-running Managed Agents session**

Our coding assistant runs in Claude Managed Agents sessions, each a running agent instance inside an environment. This note records what we build and what we leave to the platform.

**Left to the platform.** We write no history summarizer. When a session nears maximum context, built-in context compaction condenses its history automatically so the work carries on. We also add no caching layer for session history, because built-in prompt caching already caches repeated historical tokens, cutting cost and processing time.

**Watching a session.** Developers get two live views. The Anthropic Console shows tool calls and messages in real time at `https://platform.claude.com/workspaces/{workspace}/agents/sessions/{session_id}`, and we log that link right after creation, filling in the workspace our API key belongs to. Those who prefer a terminal use the `ant` CLI:

```sh
ant beta:sessions:events stream --session-id "$SID" --format yaml
```

**Showing thinking.** Extended thinking is enabled by default, so `agent.thinking` events can appear in the stream. They signal progress and have no thinking content. Our interface shows a "thinking" indicator and has no reasoning panel.

**Settled at creation or changed later.** We choose `vault_ids` (MCP credential references) when creating the session, since any update that sets the field is rejected. We also set `budget`, the spend cap, up front, because an update can only change or remove it. Later updates may override `title`, `metadata`, and the session-local `agent.tools` and `agent.mcp_servers`.